**Q: Unattended Agent SDK job, Python. What do I catch when a run fails, and can I still log the cost?**

Catch `ResultError`. When a Claude Agent SDK run ends with a terminal error result, the SDK raises it as that exception. The Claude Cookbook's scheduled repository reviewer wraps each call to its `run_review` helper in a `try` block, then logs the exception's `subtype`, its `terminal_reason` and the cost stored in its `data`:

```python
except ResultError as exc:
    cost = (exc.data or {}).get("total_cost_usd")
    cost_str = f"{cost:.4f}" if isinstance(cost, (int, float)) else "n/a"
    print(
        f"REVIEW-CYCLE-INCOMPLETE stage=run-2 subtype={exc.subtype} "
        f"reason={exc.terminal_reason} cost_usd={cost_str}"
    )
    raise
```

The `or {}` covers an empty `data`, and the logged cost falls back to "n/a" whenever the value isn't a number.